Leaving freshness information out of a community legal skill has two visible consequences in Anthropic's claude-for-legal repository. Users see a warning when they install the skill and again when they invoke it, because legal-builder-hub labels a skill without those `SKILL.md` fields "freshness unknown". In addition, a skill that ships a `references/` folder without stating when the author last verified it, through `last_verified`, is marked "Some Concern" by the hub's skills-qa review.